Six descriptive keys in a Claude Code plugin manifest (`plugin.json`) say what the plugin is and where it comes from. `description` is a short explanation of what it provides. `author` is an object with a required `name` and optional `email` and `url`. `homepage` is a documentation URL and must parse as a URL, while `repository`, the source repository URL, isn't validated. `license` holds an SPDX identifier such as `MIT` or `Apache-2.0`, and `keywords` is an array of discovery tags.

```json
{
  "name": "deploy-tools",
  "description": "Deployment commands, a review agent, and a status monitor",
  "author": { "name": "Example Team", "email": "dev@example.com" },
  "homepage": "https://example.com/docs/deploy-tools",
  "repository": "https://github.com/example/deploy-tools",
  "license": "MIT",
  "keywords": ["deployment", "ci"]
}
```